# Design Note: Reply Shapes for an MCP Weather Server

**Context.** We are writing a Model Context Protocol (MCP) server for specification version 2026-07-28. It offers a `get_weather` tool that clients invoke with the `tools/call` method. This note fixes three reply shapes. `CallToolResult` is the object that the server returns as the result of a tool call.

**Shape 1: text only.** The simplest reply carries one text block. It echoes the `id` of the request, here `call-tool-example`:

```json
{"jsonrpc": "2.0", "id": "call-tool-example", "result": {"resultType": "complete", "content": [{"type": "text", "text": "Current weather in New York:\nTemperature: 72°F\nConditions: Partly cloudy"}], "isError": false}}
```

**Shape 2: text plus structure.** When we return readings as data, we use `structuredContent`, the optional field for the structured result of a call. We follow the specification's example, in which the same values appear twice, as serialized JSON in a text block and as a JSON object:

```json
{"resultType": "complete", "content": [{"type": "text", "text": "{\"temperature\": 22.5, \"conditions\": \"Partly cloudy\", \"humidity\": 65}"}], "structuredContent": {"temperature": 22.5, "conditions": "Partly cloudy", "humidity": 65}}
```

An object suits this tool, though the field accepts any JSON value: object, array, string, number, boolean or null. Should we define an `outputSchema` for the tool, whatever we place in `structuredContent` must conform to it.

**Shape 3: no tool result at all.** Some failures do not originate from the tool. If a client names a tool that we cannot find, we send an MCP error response rather than a `CallToolResult` whose error flag, `isError`, is true. The same channel is the one intended for an error saying that a server does not support tool calls and for any other exceptional condition.